**I'm reviewing a pull request that hardcodes a beta header for memory store calls. How can I tell whether the author picked the right value?**

Check which platform the code talks to. Memory stores, the beta Managed Agents feature that lets an agent keep information across sessions, need a header that varies by platform:

| Platform | Header on memory store requests |
| --- | --- |
| Amazon Bedrock | `managed-agents-2026-04-01` |
| Claude API | `agent-memory-2026-07-22` |
| Claude Platform on AWS | `agent-memory-2026-07-22` |
| Claude Models on Google Cloud (Anthropic managed) | `agent-memory-2026-07-22` |

Reject the change if it sends `agent-memory-2026-07-22` to Amazon Bedrock, or if it puts both values on one memory store request, which returns a 400 error on the other three platforms. Session endpoints, including the call that attaches a store to a session, use `managed-agents-2026-04-01`.